An operator at a publishing house is about to open new hosts on a self-hosted Claude Managed Agents server so that an editing agent can get tokens for a manuscript MCP server. She wants proof that the standard procedure won't open more than she intends.

Setup for workload authorization grants (beta) includes a check for this. She lists agents through the API, then finds that call's `/v1/agents` `request` line in a server's `info`-level log. Three outcomes are possible:

- The line has status `200` and no `workspace` field. She can go on and allow the hosts.
- The line is missing or has another status. She fixes the call or the log level and tries again.
- The line has a `workspace` field. The standard steps can open other hosts, so she stops and reads the rules for `config.mcp.allowed_hostnames` in the documentation in her release's archive.